Which matter is currently active is recorded in exactly one place by the matter-workspace skill of the ai-governance-legal plugin in Anthropic's claude-for-legal repository, with no state file on the side. Running `switch` changes that one record, and running `none` writes `none — practice-level context only` into it. The record is a line in the practice profile, the practice-level CLAUDE.md, under the heading `## Matter workspaces`, and it is labeled `Active matter:`.